**Q: Optional attachment, or several files in one argument. Possible with Claude connector uploads?**

Yes to both. With the experimental MCP extension `io.modelcontextprotocol/files`, a tool on your MCP server takes a user's file through an object schema marked with `x-mcp-file`. Claude might not recognize that file object if you change its `properties` or `required`, but three variations work:

* **Optional file**: write an `anyOf` of the file object and `{"type": "null"}`.
* **Several files**: use an array whose `items` is the file object.
* **A digest that you verify**: add `digest`, the file's SHA-256, to the file object's `required`.

In all three, `x-mcp-file` sits on the file object itself, not on the surrounding `anyOf` or array. The `anyOf` goes on the argument, because at the root of `inputSchema` it can keep calls from reaching your server.